**Telemetry default on bootstrap-server deployments**

Telemetry on bootstrap-server deployments, the third-party (3P) deployments that receive configuration from a bootstrap server, changed in Claude Desktop v1.24012.0 on 2026-07-21. It began defaulting to disabled until the server explicitly enabled it. Before that version, this default applied only to FedRAMP hosts. The release also added the ability to disable error and usage reporting through bootstrap configuration.